`BetaToolUseBlock`, from `anthropic.types.beta` in the Anthropic Python SDK, can be built by hand to try a computer toolset driver without calling the API. Pass the block to the driver's `tool_result()` method. In the example, `desktop` is an instance of your `BetaAbstractComputerToolset20260801` subclass, and the block requests a `left_click` at `[640, 360]`.

```py
from anthropic.types.beta import BetaToolUseBlock

desktop.tool_result(
    BetaToolUseBlock(
        type="tool_use",
        id="toolu_1",
        toolset_name="computer",
        name="left_click",
        input={"coordinate": [640, 360]},
    )
)
```